Two Claude Opus models have training data that ends in January 2026: versions 4.7 and 4.8. Moving from Claude Opus 4.7 to Claude Opus 4.8 therefore brings no later knowledge cutoff, which is the end date of a model's training data. An event from May 2026 falls after the cutoff of both, so they may not know of it or may describe it inaccurately.